**Q: Where do I pick my plan level for the Claude API? I signed up and was never asked to choose how high my limits should be.**

The initial placement isn't something you select. Claude API limits are defined by usage tier, a level such as Start, Build or Scale that determines the limits your organization gets. Organizations are placed on a tier automatically, based on two things: their usage history and their account standing.

That placement isn't permanent. As your organization uses the API over time, it can move to a higher tier. To check the tier you are on today, open the Rate limits page in the Claude Console at `platform.claude.com/spending/rate-limits`. If the standard limits for your tier are too low, you can also request higher limits.